**Skipping the host mount for per-session sandboxes**

You might expect to map memory folders out to the host so they outlive a short-lived sandbox. Claude Managed Agents (beta) does not need that on self-hosted environments. The enduring version of each memory is held by the memory store, and the files in the sandbox are a downloaded copy that the worker syncs back. What the image must supply is a writable `/mnt/memory`. This applies when each session runs in a separate sandbox, known as the sandbox-per-session pattern.